# Review comments: structured outputs change in a Go service

The pull request adds structured outputs to a service that calls the Claude Messages API through the Anthropic Go SDK (anthropic-sdk-go). Its description reads:

```text
SDK version: 1.18.0
Message format sent in: output_format
Also planned: read stop_details, use param.SetJSON
```

**Comment 1, on the version and field.** Version 1.18.0 (2025-11-14) added the structured outputs beta. Structured Outputs in the Messages API came in 1.20.0 (2026-01-29), which also moved the message format to `output_config` in place of `output_format`. Please upgrade and send the format in `output_config`.

**Comment 2, on `param.SetJSON`.** This helper was also added in 1.20.0, so 1.18.0 does not include it.

**Comment 3, on `stop_details`.** Structured `stop_details` were added to message responses in 1.29.0 (2026-04-01). That makes 1.29.0 the real minimum for everything listed.

**Comment 4, on request shaping.** Check the older helpers before writing new ones. Version 0.2.0-beta.4 (2025-05-18) added param struct overrides, an escape hatch to omit required param fields, custom HTTP client support and reading the base URL from an environment variable. Version 1.5.0 (2025-07-03) added an escape hatch for null slices and maps, a debug log helper and `RequestID` on API errors, and 1.8.0 (2025-08-08) added optional JSON HTML escaping.

**Comment 5, on copied snippets.** Examples older than 0.2.0-beta.4 may use outdated names. Its breaking changes renamed the `resp` package, altered array variant, union variant and core function names, and reworked param subunions.